**data-consolidate: Step 3, Pull connector data**

Step 3 of the data-consolidate skill in Claude for Manufacturing pulls connector data. It reads the ERP (enterprise resource planning system), which is NetSuite or Infor M3, and any live CMMS (maintenance management) connector, scoped to the same date window as the file exports. The skill sorts keys that fail to match into eight mismatch classes, and pulling a wider window than the files cover would create Class 7 mismatches out of nothing.